Tomas maintains a language school's student portal in Vue 3. He needs one reusable component for video lessons and is unsure what to import, what the parent should pass in and what state to keep.

The Zoom plugin for Claude (anthropics/knowledge-work-plugins) shows a Composition API example for the Zoom Video SDK in `components/VideoSession.vue`, written with `<script setup lang="ts">`. The parent supplies three props through `defineProps`: `topic`, `signature` and `userName`, the values later used to join. Five `ref()`s hold the client, the stream, the `isJoined` flag, the video container element and the participants list.

```typescript
import { ref, onMounted, onUnmounted } from 'vue';
import ZoomVideo, { VideoClient, Stream, VideoQuality } from '@zoom/videosdk';

const props = defineProps<{
  topic: string;
  signature: string;
  userName: string;
}>();

const client = ref<typeof VideoClient | null>(null);
const stream = ref<typeof Stream | null>(null);
const isJoined = ref(false);
const videoContainer = ref<HTMLDivElement | null>(null);
const participants = ref<any[]>([]);
```